# Three misconceptions about delivering late results to Claude

Async tools on the Claude Messages API let a slow call finish in the background, on models that support the feature. Its final `tool_result` is a *late result*. Anthropic's Python loop collects these with `take_finished(seconds)`, which waits up to that long for a running call to finish and returns whatever is done.

**"Late results can only go out in reply to `wait`."** The loop looks for finished calls on every response that has tool calls, even if the hold limit is 0. When a response asks for `list_packages` just after the tests have completed, one `user` message carries both, with first results in front:

```python
add_results([*first_results, *late_results])
```

**"A held `wait` call needs one message for its answer and another for the result."** A hold, which leaves the wait call unanswered, ends when a running call finishes or the time limit passes. At that point the wait answer and any late results are sent together.

**"A response without tool calls means the conversation is over."** A turn can end while tests are still running, so the loop stores the response and keeps waiting:

```python
MAX_IDLE_SECONDS = 1800

if not calls:
    add_response(response.content)
    late_results = take_finished(MAX_IDLE_SECONDS)
    if not late_results:
        return
    add_results(late_results)
    continue
```

The wait lasts at most 30 minutes. A call that finishes within it has its result added, and the loop makes another request. The function returns in two situations: no call was running when the turn ended, or the 1800 seconds passed without a result.